The session `budget` in Claude Managed Agents (beta `managed-agents-2026-04-01`), a hard spend cap, is create-only. It can be added only in the `POST /v1/sessions` request that creates the session. Once a session has a cap, later calls to `POST /v1/sessions/$SESSION_ID` may change it or remove it. The creation body below includes a $25.00 cap, written in cents:

```json
{
  "agent": { "type": "agent", "id": "agent_abc123" },
  "environment_id": "env_abc123",
  "async_tools": { "type": "enabled" },
  "budget": {
    "type": "limit",
    "max_list_cost": { "amount": "2500", "currency": "USD" }
  }
}
```